**Setting environment variables for Claude Code Action v1.0**

A workflow that needs environment variables such as `NODE_ENV` or `CI` in Claude Code Action v1.0 declares them as JSON, in an `env` object passed through the `settings` input:

```yaml
- uses: anthropics/claude-code-action@v1
  with:
    settings: |
      {
        "env": {
          "NODE_ENV": "test",
          "CI": "true"
        }
      }
```

Anyone migrating from v0.x converts the older plain lines, like `NODE_ENV: test`, into this JSON form. Those lines belonged to the v0.x input that `settings` with an `env` object replaces, which was called `claude_env`.